# Threads in a CAISey read

Anthropic's Claude for Financial Advisors plugin (GitHub repository anthropics/claude-for-financial-advisors) includes a file, `providers/cais/ask-caisey.md`, that governs how Claude questions CAISey, the assistant of CAIS. A "read" of CAIS is one that asks CAISey about a client's alternative investments or about a fund through the `ask_caisey` tool. Each call opens or continues a thread in the signed-in advisor's CAISey history, and four rules decide which thread a question belongs in.

The first rule is that a read starts its own thread. Its opening question is sent with no `session_id`. A session ID may turn up in the read's dispatch, in the output of `list_caisey_sessions` or somewhere else, and Claude is told to use none of them. It is never to list, read back or continue an earlier thread, even when it was handed the tools that do so.

The second rule keeps the rest of the read in that thread. The reply to a which-household question and the single follow-up both use the `session_id` that the opening answer returned. The third rule sets the pace at one call at a time on a thread, each sent after the last has answered. The fourth limits a thread to one subject: a question about another household, or about a fund with no client named, goes in a new thread.

The plugin retains little about these threads. Every CAISey answer ends with a link under members.caisgroup.com/caisey/ to the full session transcript, with citations and data visualizations. Claude is told to return the whole address under `sources:`, once for each thread and whatever status the read returns, as `CAISey session: <the address>`. The session ID inside that address is the only record of the thread the plugin keeps.